A theater company's stage-management assistant files its notes by production, and the developer answers folder requests by dumping a raw recursive listing with byte counts and hidden system files. A tidier format is recommended for the memory tool on the Claude API, in which the application serves Claude's persistent files. When a `view` command names a directory, the result should resemble this:

```text
Here're the files and directories up to 2 levels deep in /memories, excluding hidden items and node_modules:
4.0K	/memories
1.5K	/memories/hamlet_props.txt
2.0K	/memories/lighting_cues.txt
```

The header comes first, with the requested path filled in. Each later line holds a human-readable size such as `5.5K` or `1.2M`, one tab character, and a path. The listing stops at 2 levels deep. Items whose names begin with `.` are left out, and so is `node_modules`. A handler may use other text if the application needs it.